**Failing a CI job on preserved-thinking breaks**

A CI job can catch history edits that invalidate thinking blocks on Claude models with preserved thinking, such as Opus 5.5+, by watching for a non-zero exit. The value 1 means different things in the two scripts involved. From the request-diff script `prefix_diff.py`, it reports a mismatch or chain break. From the replay probe, it reports an inconclusive conversation, while 2 means one or more conversations broke and 0 means none did. Those three values carry no severity ordering, and they belong to `drop_block_probe.py`.